One build server at a board-game publisher hosts two agent workers, one for rulebook layout and one for card proofs. Both inherit the same shell variables, and the admin has been swapping exports before each launch.

Flags on `ant beta:worker poll`, the `ant` CLI worker for self-hosted Claude Managed Agents, end the swapping. They fall back to `ANTHROPIC_ENVIRONMENT_ID` and `ANTHROPIC_ENVIRONMENT_KEY` when omitted, and `--environment-key` overrides the variable. `--workdir` sets the directory tools operate in; tool calls are sandboxed to it, and it defaults to `.`, the current directory. The second worker therefore gets explicit values:

```sh
ant beta:worker poll --environment-id env_... \
  --environment-key sk-ant-oat01-... --workdir /workspace/cards
```

Further flags include `--unrestricted-paths`, `--max-idle` (default `60s`) and `--log-format`. Running `ant beta:worker poll --help` describes them.